**`inferenceModelPricing` and unpriced models in the status line cost**

`inferenceModelPricing` is the Claude Desktop on third-party (3P) configuration key where you give a model ID a rate. It matters for the session cost sent to a status line program, the installed program that prints a line of text above the message box. A model ID that can't be matched to a Claude model, such as an opaque gateway alias, adds nothing to that sum. Once you set a rate for the ID, only its later usage counts. Nothing in the program's JSON input indicates that `cost.total_cost_usd` is a partial sum.